**What single sign-on adds to a self-hosted server**

With single sign-on set up, a self-hosted Claude Managed Agents server accepts tokens issued by your OpenID Connect identity provider, and roles are assigned by group. Enabling it doesn't retire the server API key, which continues to work. The feature is optional, and it belongs to the set of features that only the self-hosted product has.